An app developer integrating a vendor's product has a two-part question whose answer is scattered over several help pages. According to Anthropic's Mintlify case study, every documentation site on Mintlify, a developer documentation platform, included an assistant built on Claude Opus 4.5 for questions of this kind. It answered natural language questions from documentation, code examples and live API schemas. The case study's example query was "How do I set up authentication with SSO and then customize the user profile page?" The assistant broke such compound, multi-step questions down, pulled from multiple documentation sections and delivered coherent step-by-step answers. It relied on tool use to fetch live API schemas, so that its responses reflected the current state of each Mintlify customer's product.